**Q: I've built a reviewer agent and a test-writer agent in Claude Managed Agents, each with its own prompt and tools. I want a main agent to use them and ask follow-ups. What fits?**

Delegation to subagents fits both needs. It is the approach for specialists that you list, with their own system prompts and tools, and for cases where the agent should follow up with a subagent after it reports. List the two agents in `subagents.predefined_agents` inside the main agent's `multiagent` block.

Each subagent works in its own session thread, which you can list and stream. Delegation is one level deep, so the reviewer cannot delegate onward. A session also holds at most 25 child threads at a time, idle ones included. The feature is in beta, and the `multiagent_20261001` type is unavailable on Amazon Bedrock.